An app that should act once an agent finishes its task and waits for input can hear about it through two channels in Claude Managed Agents (beta), and they spell the event differently. Stream event types and webhook event types are separate lists whose names don't always agree. On the session event stream, look for `session.status_idle`. In a webhook handler, the string to compare against is `session.status_idled`.